**Catching many mid-sized instruction files**

Instructions for Claude Code can be spread over many mid-sized files and @-imports instead of sitting in one large file. To catch such setups, Claude Code 2.1.281 began also counting instruction files together. The feature that does this combined counting is the large CLAUDE.md startup notice.